While reviewing a pull request, infrastructure engineer Mei-Ling sees new code that adds and retires certificates for her organization's network tunnels through the Claude API. Her question for the author is whether those calls are in good standing.

All four tunnel certificate endpoints are marked Deprecated in the Claude API beta reference. They live under the path of a single tunnel, identified by `tunnel_id`:

```
POST /v1/organizations/tunnels/{tunnel_id}/certificates
GET  /v1/organizations/tunnels/{tunnel_id}/certificates
GET  /v1/organizations/tunnels/{tunnel_id}/certificates/{certificate_id}
POST /v1/organizations/tunnels/{tunnel_id}/certificates/{certificate_id}/archive
```

The first is Create Tunnel Certificate and the second is List Tunnel Certificates; they share one path and differ only by method. The third, Get Tunnel Certificate, adds a `certificate_id`. The fourth, Archive Tunnel Certificate, is a POST to that certificate's `/archive` path. Mei-Ling comments on the review that create, list, get and archive all carry the Deprecated label.